**Python snippet for a US-only inference agent on Claude Managed Agents? And how do I confirm it took?**

Create the agent with `model` as a dictionary that holds the model `id` and `"inference_geo": "us"`. This uses the Python SDK's beta agents API, since Claude Managed Agents is in beta:

```python
agent = client.beta.agents.create(
    name="Geo-pinned assistant",
    model={
        "id": "claude-opus-5-6",
        "inference_geo": "us",
    },
    system="You are a helpful assistant.",
)

print(f"Inference geo: {agent.model.inference_geo}")
```

The call pins an agent running `claude-opus-5-6` to US inference. For confirmation, read the response: the returned agent includes the value in its `model` object, available in Python as `agent.model.inference_geo`, which the last line prints.